Lena, a product manager who codes occasionally, has cloned a sample chat bot and sees several pieces to configure. She doesn't know which comes first and would like to be led through them.

The Slack × Claude Managed Agents quickstart in anthropics/claude-quickstarts, which lets users @mention an Anthropic-run agent in Slack, has a guided setup of three commands:

```bash
cd managed-agents/slack
bun install
claude "walk me through setting this up"   # reads skill.md and drives the rest
```

The last command reads the project's `skill.md`, the file that holds the mental model, gotchas, setup checklist and debugging guidance. Claude walks through the Slack app, the agent and webhook, the env vars and `bun run dev` in the order that works. That order matters because Slack verifies the Request URL the moment it is saved, so the server has to be up first.